**From a stripped reminder to a production alert**

Many agent harnesses inject a reminder on each turn and remove it on the next request. Claude Fable 5.2 has preserved thinking, which binds every `thinking` block to the messages before it, so removing the reminder is an edit to history. The Claude API's prefix check detects the mismatch. Two names belong to that check, `prefix_mismatch_behavior` and `input_transformations`, and its result is documented separately for each model, so the model in use has to be known before a result is interpreted.

A preserved-thinking migration sizes this cause with three figures: how many conversations it affects, the turn at which the first break occurs, and the turns of reasoning lost. The third figure sets the cause's rank among the others. Requests are the wrong unit, because one stale block fails again on each later request that replays it.

For altering instructions once a conversation is under way, the Claude API offers mid-conversation system messages, which use `role: "system"` and `clear_at`. Whatever fix the team writes is proved with the API's own response on a replay.

The migration report then states what was set, and where, for three operational items. The production setting is `"error"` or, as a stopgap, `"drop_block"`, chosen explicitly; `"error"` is ruled out while a measured but unfixed cause remains. The CI replay runs one multi-turn capture per traffic class with `"error"`, so a new prefix edit fails the build. The alert fires on the first `prefix_binding_mismatch` entry per conversation. The closing entry lists what is still needed, whether a measurement budget or an eval prerequisite, or says "no changes recommended".